**Q: Half our deals are just called "Renewal". If I ask Claude to check one by name through Common Room, how does it know which one I mean?**

The roi-attribution skill in the partner-built Common Room plugin anticipates this in path B, its outcome-first spot check for 10 or fewer named opportunities. Path B looks up an opportunity's contacts by filtering on the opportunity's name, and names such as "Renewal" or "Expansion" repeat.

So Claude first counts the opportunities that carry the name. When more than one matches, it has two options: add the Account group, using that account's domain, to the filter so the lookup points to one company, or ask the user which opportunity is meant.